# Organization-Owned and Member-Owned Plugins in the Claude API Compared

A Plugin in the Claude API's beta organization endpoints belongs either to the organization or to a member. The listing calls cover both sides, while the calls that describe who gets a Plugin are specific to one kind of owner.

**Calls that span both sides.** Plugins live in plugin marketplaces, and `GET /v1/organizations/plugin_marketplaces` lists those marketplaces newest first, including the organization's own and its members' personal ones. `GET /v1/organizations/plugins` lists the Plugins created under the organization, also newest first, whether they sit in an organization marketplace or in a member's personal marketplace. To fetch one Plugin by ID, call `GET /v1/organizations/plugins/{plugin_id}`.

**Calls that differ by owner.**

| | Organization-owned Plugin | Member-owned Plugin |
|---|---|---|
| Record of who gets it | Installation settings, which say which members it is for | Shares that the owner has given |
| Listing call | `GET /v1/organizations/plugins/{plugin_id}/installation_settings` | `GET /v1/organizations/plugins/{plugin_id}/shares` |
| Order | Most recently created first | Most recently granted first |
| Possible audiences | The whole organization or one RBAC Group | Every member of the organization, an RBAC Group, or one member |

An RBAC Group is a group of Users in the Claude Enterprise tenant. Installation settings can also be written through the API: `POST /v1/organizations/plugins/{plugin_id}/installation_settings/{target}` sets or changes the setting for the whole organization or for one RBAC Group, and a `DELETE` on that path removes the Plugin's own setting for that audience.